Start, Build and Scale are the Claude Platform usage tiers in which a default fast mode rate limit applies. The default exists for Claude Opus 5.5, Claude Fable 5.2 and Claude Mythos 5.2, and organizations in those tiers do not have to request access to use fast mode with these three models. Fast mode is the premium option for up to 2.5x higher output tokens per second. The Evaluation tier is the exception: an organization there can use fast mode with these models after moving to Start, Build or Scale.